**Our plant profile in Claude for Manufacturing shows the ERP as `file`. I take it that means the connector setup is unfinished?**

That reading is mistaken. The plant profile is the record that the plugin's `onboarding` skill writes, and its `### Systems` section can list a system as `file` or as `live`. A `file` entry is the plant's own decision, recorded at onboarding, and skills work from that system's exports. The plugin's shared reply rules state that such a system is not "waiting to be connected". This matches the plugin's README, which describes scheduled exports as "the designed path, not a fallback" and says connectors make the data fresher but are never mandatory.